Picture three programs that share one old credential for the Claude API: a backend job with an identity provider, a test script on an engineer's desktop, and an unattended server with no identity provider. Each needs a different successor. Workload Identity Federation suits the backend job, CLI sign-in suits the desktop script, and the remaining server falls under other code, which takes a personal or service account key; being unattended, it should get the service account kind. Sorting by where code runs is how Claude Platform decides what replaces a legacy workspace key.